The director of a regional history museum is responsible for every word on its website. A staff member proposes using an AI tool to improve how the site appears in search, and the director has one question before agreeing: could the tool alter a page or post an article without anyone seeing it first?

For the Hermoso SEO & AI Search plugin in the Claude marketplace, the listing answers directly: "Every publish and change is previewed and runs only after you approve it." The statement has two parts. First comes a preview of what the plugin intends to publish or change. Then the action waits, running only once the user gives approval. The word "every" makes the claim cover changes as well as new publications such as blog posts. By the listing's account, the museum's staff member would see each proposed action and decide whether it goes ahead.